# Decision Guide: Choosing a Chart Type in Task 4 of the Initiating-Coverage Skill

Task 4 (Chart Generation) of the initiating-coverage skill, in the `anthropics/financial-services` repository, includes a reference that matches each kind of data to a chart type. Start from what the chart has to show.

- **A trend over time**, such as revenue, margins or stock price: use a line chart.
- **Revenue by product, or the composition of market size**: use a stacked area chart.
- **Revenue by geography, or a quarterly breakdown**: use a stacked bar chart.
- **DCF (discounted cash flow) sensitivity, or a correlation matrix**: use a heatmap.
- **The valuation football field, or peer rankings**: use a horizontal bar chart.
- **A revenue bridge, margin analysis or DCF build-up**: use a waterfall chart.
- **Growth vs. valuation**: use a scatter or bubble chart.
- **The product portfolio**: use a 2×2 matrix.
- **Competitive positioning**: two types are listed for it, the scatter/bubble chart and the 2×2 matrix.

Four of these pairings belong to charts that Task 4 marks as mandatory:

1. chart_03, Revenue by Product (stacked area)
2. chart_04, Revenue by Geography (stacked bar)
3. chart_28, DCF Sensitivity (heatmap)
4. chart_32, Valuation Football Field (horizontal bar)

The workflow file describes these four as critical for the valuation and financial analysis sections of the report. They sit inside a minimum of 25 required charts. Between 1 and 10 optional charts may be added on top, which brings the total to somewhere from 26 to 35.